**BAA coverage is separate from ZDR eligibility**

Coverage under a Business Associate Agreement (BAA) is determined apart from zero data retention (ZDR) eligibility on the Claude API. A feature can be ZDR eligible and still be uncovered, and a ZDR arrangement won't block it, so a successful response tells you nothing about your BAA. Before protected health information (PHI) goes through a feature, consult the HIPAA Implementation Guide at trust.anthropic.com/resources as well as the feature eligibility tables.